Suppose two `session.status_run_started` deliveries reach the example Python webhook handler for self-hosted Claude Managed Agents workers (beta) close together. Their work items run concurrently, and neither gets a process or sandbox of its own. If both sessions attach the same memory store, plan to isolate them from each other. Running one sandbox per session is the deployment pattern that offers a fresh filesystem. Under the single-process handler, the filesystem is common to all sessions, including `/workspace` and `/mnt/memory`.